**What is the Harvey thing in the Claude marketplace? I saw the name but have no idea what it does.**

Harvey appears in the Claude marketplace as an integration for legal work. Its listing says it brings "Harvey's legal intelligence into Claude" and sums up its purpose as "Answer legal queries, search vaults, and research." The connection runs through the Harvey MCP server, which gives Claude tools for asking Harvey general legal questions, analyzing Vault projects, and researching with select knowledge sources. The marketplace page has an "Add to Claude" link for setting it up.